# A mentoring conversation about nested claims in federation rules

*A new engineer is writing her first rule for Workload Identity Federation (WIF), which exchanges an identity provider's JWT for a short-lived Anthropic access token.*

**She asked:** My tokens have a top-level string claim, `environment`, and a nested one, `owner.team`. Can `claims` check both?

**He answered:** Only the first. The `claims` matcher is a map of strings to strings. Each key is a top-level claim name, and the claim must equal the value exactly. Nested, numeric, boolean, list and map claims need `condition`, which holds a Common Expression Language (CEL) expression.

**What can the expression see?**

One variable, also called `claims`. It is a map of the full decoded claim set, and nested objects appear as nested maps. The expression has to evaluate to `true`.

```json
{
  "match": {
    "audience": "claude-workloads",
    "claims": { "environment": "production" },
    "condition": "claims.owner.team == \"search\""
  }
}
```

**If the team matches but the environment doesn't, does the token get in?**

No. A `match` block has four possible matchers: the strings `subject_prefix` and `audience`, the `claims` map, and the CEL string `condition`. Every one you populate must pass.

**My `aud` is an array with three values.**

That works. `audience` is satisfied when any element equals the string exactly.

**Why not move everything into CEL?**

A CEL condition is a security boundary. If it returns `true` for more inputs than you intended, it grants more access than you intended. `environment` fits a static matcher, so leave it in `claims`, and use `condition` just for the nested team.